**Questions and answers on TRES report signatures and checks**

These answers follow the tres-report-analyzer skill in the TRES Finance plugin for Claude Code, which analyzes TRES Finance XLSX exports.

*How do the two ERP reports differ?*
ERP Pre-Sync has `Chart of Accounts Summary` plus `raw_data` with Configuration Status. ERP Post-Sync is a lone `raw_data` tab of about 8 columns, including Sync Status. For ERP reports the skill covers the configuration status breakdown (ready versus misconfigured), missing account mappings, failed syncs and error patterns, and a debit/credit balance check.

*How are the transaction reports recognized?*
Realized Gains & Losses has `Summary Per Asset`, `Summary Per Year`, `Summary per Tx Activity` and `raw_data` with a Realized Gain column. Transaction Ledger is a single `raw_data` tab with basic transaction columns, and Cost Breakdown is one with COGS Lot columns. Analysis of these three covers total transaction count, date range, the largest transactions by fiat value, total realized gains or losses if applicable, the classification breakdown and any unclassified transactions.

*Which other reports have only `raw_data`?*
Rollup Parent TX Hash points to Rollup Breakdown, and Price Source to Asset Fiat Values. Cost Basis Stack shows Purchase Date and Remaining Quantity, Cost Basis Inventory shows Sub TX Index and Is Taxable, and Organization Wallets has wallet registry columns.

*What identifies Asset Roll Forward, V2 and Archives?*
Asset Roll Forward pairs `Overview` with a `raw_data` tab containing a Safety Check column. Asset Balances V2 consists of `Asset Balances - PT`, `Cost Basis` and `raw_data`. Asset Balances - Archives has `Fiat Value Summary`, `Amount Summary By Application`, `Amount Summary` and `raw_data`.